Before a launch, a backend developer named Tomás is asked to review the layer that lets his company's AI assistant reach the order database, shared folders and a shipping service. He wants to know how much damage a break-in at that layer could do.

In Anthropic's guide "Zero Trust for AI Agents", this capability is called tool access: it allows agents to interact with APIs, databases, file systems and external services. Tool access includes the Model Context Protocol (MCP), which standardizes how agents connect to these resources. The guide warns that a compromised MCP stack can lead to three outcomes: data theft, malicious code execution and sabotage. Tomás can use those three as headings for his review, asking of each connection what could be stolen, what code could be run and what could be sabotaged.